**Who presents Anthropic's commerce agents webinar, and can I still watch it?**

The webinar is called "Building Claude Commerce Agents", and Anthropic lists it as available on demand. Ali Shazal, who works in Applied AI at Anthropic, leads the walkthrough of Anthropic's new blueprints for two kinds of commerce agent: consumer agents and merchant agents. The description also promised his unfiltered advice from working with teams that build these experiences on frontier AI. Nick Hernandez, Anthropic's GTM Lead for Commerce, is the other featured speaker. The session was announced with a live Q&A, and attendees were invited to bring hard questions on building, auth and latency.